**How to set up a rate table for Claude Sonnet 5 and Claude Sonnet 5.5 evaluations**

Teams that compare Claude API models often price their evaluation logs from token counts. To make your totals line up with Anthropic's cost-and-intelligence guide, build the table on the same rates.

**1. Give every model its own row.** All values are USD per million tokens.

```python
RATES = {
    "Claude Sonnet 5":   {"input": 2.00, "output": 10.00},
    "Claude Sonnet 5.5": {"input": 2.00, "output": 10.00, "cache_read": 0.10},
}
```

The guide prices Claude Sonnet 5 at $2 for input and $10 for output. Its Claude Sonnet 5.5 figures from September 24, 2026, use that same pair.

**2. Enter the cache-read rate per model.** A cache read is input served from the prompt cache. Claude Sonnet 5.5 currently charges $0.10 per million for it, down from $0.20 at launch. Do not copy that value into the Claude Sonnet 5 row or any other row, because cache-read prices vary by model. Look each one up.

**3. Apply the rates to recorded counts.** Anthropic did this for the September 24 runs, pricing each run's recorded tokens at the current cache-read rate. A Claude Sonnet 5.5 log with 3 million input tokens, 1 million output tokens and 40 million cache-read tokens comes to $6 + $10 + $4 = $20 for those three categories.

**4. Label the output.** Anthropic marks charts "notional USD" when the amounts are token counts priced at set rates and are not invoices. Your totals are the same kind of number.

**5. Note the differences.** Anthropic's September 24 runs used a pre-release build of Claude Sonnet 5.5, with no attempt answered by a fallback model.